Kofi told a print-shop customer that a fix would arrive "soon". The customer has now written back twice asking what that means, and Kofi wants his next reply to stop the guessing.

One writing rule in the `/draft-response` skill of Anthropic's customer-support plugin covers this case. It tells Claude to include specific dates and times, not relative terms. The skill's own example is "by Friday January 24" instead of "in a few days". The rule reflects a core principle of the skill, which is to use concrete details, timelines and names and to avoid vague language.

Each draft also ends with internal notes that are not sent to the customer. These include "Things to verify", which lists facts or commitments to confirm before sending, so Kofi can check that a promised date is one he can keep.